Contract redlining is a Claude Academy use case in the Legal category, built for Claude Cowork and listed at 15 minutes. In it, Claude reviews an incoming contract, such as a master services agreement (MSA), clause by clause against the team's contract playbook, the document that sets out the team's standard positions. Each clause receives a green, yellow or red rating, and Claude drafts redlines, meaning proposed edits to the contract text, that the team can send back to the counterparty.